**Q: Which Claude models had prompt caching when it was first announced?**

Three models: Claude 3.5 Sonnet, Claude 3 Opus and Claude 3 Haiku. Anthropic's article "Prompt caching with Claude" announced the feature on the Anthropic API and said it was available for those three models in public beta. Prompt caching lets developers cache frequently used context between API calls, which reduces cost and latency for long prompts. The list of three models describes the beta launch as that article announced it. To start using the public beta, the article pointed developers to Anthropic's documentation and pricing page.